Configuring Claude Enterprise person by person stops being practical when membership runs from hundreds to tens of thousands. The workable approach is to set capabilities once for a named set of members, which Claude Enterprise calls a group. There are two ways to get these sets: Claude reads them automatically from an identity provider (IdP) over SCIM, or, where no sync is in place, they are built manually in Organization settings.